# Code Review: Shell Script for the Compliance API's Get Project Document Content Endpoint

The submitted shell script is meant to print the email address of a project document's creator, using the Claude API's Compliance API and `jq` to read the JSON response.

```bash
curl https://api.anthropic.com/v1/compliance/apps/projects/documents/$DOCUMENT_ID \
    -H 'Authorization: $ANTHROPIC_COMPLIANCE_API_KEY' \
  | jq -r '.user.email_address'
```

**Comment 1: the authorization header.** The documented example for this endpoint sends the compliance API key as a bearer token, in the form `Authorization: Bearer $ANTHROPIC_COMPLIANCE_API_KEY`. This script drops the word `Bearer`, and its single quotes stop the shell from expanding the variable.

**Comment 2: the version header is absent.** The endpoint lists two string headers, `anthropic-version` and `x-api-key`, and only `x-api-key` is marked optional. Leaving out `x-api-key` matches the documented example. That example does send `anthropic-version: 2026-10-21`, so add it.

**Comment 3: the creator may be missing.** The `user` field is normally an object with the creator's tagged (prefixed) `id` and `email_address`. It becomes null when the creator's account has been deleted, or when the creator has stopped being a member of an organization that the key may read. The script should say so plainly in its output.

The revision follows the documented curl pattern and handles the null case:

```bash
curl https://api.anthropic.com/v1/compliance/apps/projects/documents/$DOCUMENT_ID \
    -H 'anthropic-version: 2026-10-21' \
    -H "Authorization: Bearer $ANTHROPIC_COMPLIANCE_API_KEY" \
  | jq -r 'if .user == null then "creator unavailable" else .user.email_address end'
```